Grace manages accounts payable at a logistics firm, and the testers keep asking her to prove that her approvals happened. She wants to know what they will accept.

The audit-support skill in Anthropic's finance plugin (knowledge-work-plugins repository) lists six kinds of sufficient evidence for SOX control testing. These are screenshots showing system-enforced controls; signed or initialed approval documents; email approvals with an identifiable approver and date; system audit logs showing who performed the action and when; re-performed calculations with matching results; and observation notes that give the date, location and observer.

Several entries carry conditions. Grace's approval emails qualify when the approver and date can be identified, and her payment system's logs qualify when they show the person and the time. A re-performed calculation counts when its result matches the original.